**Q: In the claude-for-manufacturing consolidated dataset, if one part sits in two places, I should expect two `inventory` rows. Right?**

Right. The quantity on the `inventory` tab is the on-hand quantity at that location, so one part in two locations takes two rows, and those rows are what containment reads. In the contract's worked example, 240 of PN-4471-B are in finished goods and 60 are still at cell B:

```
site,source_system,source_ref,as_of,join_status,mismatch_class,
part_number,part_number_verbatim,location,qty,uom

Fairview,netsuite,inventory/FG-A12,2026-09-08T06:10:00-04:00,matched,,
PN-4471-B,PN-4471-B,FG-A12,240,each

Fairview,netsuite,inventory/WIP-CELL-B,2026-09-08T06:10:00-04:00,matched,,
PN-4471-B,PN-4471-B,WIP-CELL-B,60,each
```

The `production_output` tab handles quantity differently. Its quantities are `qty_good` and `qty_scrap`, and each is paired with `uom`, the unit of measure.